# Code review: a first plugin marketplace repository for Claude Desktop on 3P

A pull request adds a git-hosted plugin marketplace, the catalog from which Claude Desktop on 3P gets an organization's Claude plugins. It puts this file in a `config` folder and attaches `plugins/expense-policy` as a git submodule:

```json
{
  "name": "org",
  "owner": { "name": "Acme IT" },
  "plugins": [
    {
      "name": "expense-policy",
      "source": "./plugins/expense-policy",
      "description": "Answers questions about Acme travel and expense policy"
    }
  ]
}
```

**Comment 1, location.** The structure matches Claude Code's marketplace format, which is the right one. Please move the file to `.claude-plugin/marketplace.json` at the repository's root.

**Comment 2, name.** `org` is reserved, along with `unknown` and `org-provisioned`. Change the line to:

```json
"name": "acme-internal",
```

That value meets the rules: at most 128 characters drawn from ASCII letters, digits, periods, underscores and hyphens, beginning with a letter or digit and not ending in a period.

**Comment 3, submodule.** One folder per plugin is correct, but Claude Desktop doesn't fetch git submodules. Commit the plugin's contents as regular files. Also confirm that none of them is stored in Git Large File Storage (LFS), because the app doesn't fetch those files either.

**Comment 4, an alternative.** If the plugin needs to stay in its own repository, drop the submodule and point the plugin's `source` at that repository. It can live on the marketplace's git host, `github.com`, `gitlab.com` or `bitbucket.org`. When our organization doesn't control the repository, give the `source` a full commit SHA in `sha`.